After an afternoon of cloud configuration, Tomás, a platform engineer at a game studio, has committed `.github/workflows/claude.yml`, added the repository secrets, and set up the trust between GitHub and Google Cloud. He was about to write a throwaway script to prove that everything is wired together.

No script is needed. The way to test a Claude Code GitHub Actions setup that routes through a cloud provider is to trigger it for real. Tomás opens an issue or a pull request and posts a comment that mentions `@claude`, such as "@claude summarize what this pull request changes." He then opens the repository's Actions tab and watches the run.

His workflow uses Google Cloud's Agent Platform through `use_vertex: "true"`, but the same test applies to Amazon Bedrock (`use_bedrock: "true"`) and Microsoft Foundry (`use_foundry: "true"`). Claude's reply appears as a comment on the issue or pull request where he mentioned it.